A loan servicing supervisor watches one recurring task eat most of a working day. A colleague mentions a bank that got a similar job down to half an hour, and the supervisor suspects the number leaves out the time someone spends checking the result.

It does not leave that out. According to Anthropic's MVB Bank case study, MVB Bank used Claude to cut a loan operations workflow from 6 hours to 30 minutes, and the 30 minutes includes human review. A person still reviews the result before the task is done. The case study reports a 99% accuracy rate for this workflow. The work is carried out by one of MVB's "digital workers," the bank's term for reusable automations that take on routine manual work. The supervisor can therefore compare 30 minutes against the full 6 hours, review step included.